**Getting Cowork plugins**

Anthropic's open-source Cowork plugins, the 11 bundles of skills, connectors, slash commands, and sub-agents it released with plugin support, can be installed directly from Cowork. The full collection can also be browsed on Anthropic's website, and developers can find the plugins on GitHub. Users are not limited to the collection: they can upload a plugin of their own, which can be built using Plugin Create.